**Token counting in conversations attributed to a `passthrough` profile**

Token counting on the Claude API is sensitive to the user profile ID, the `uprof_` value that identifies an end customer. If a conversation moves between a `passthrough` ID (for a company that buys API access from you) and another ID or none, the count can skip the earlier thinking blocks. For that reason, counting calls should carry the conversation's ID in the `anthropic-user-profile-id` header, sent the same way as on Messages requests.